A language school's office coordinator, Tomás, has a folder of course handbooks and a help center full of enrollment articles. He can't write code, and he wonders whether there is a way to turn that material into a chatbot that answers students. While browsing the Claude marketplace he finds the Chatbase plugin and wants to know what the company behind it does.

According to its Claude marketplace listing, Chatbase is an AI customer support platform and AI agent builder aimed at customer service and customer experience. Teams train AI chatbots on their own documents, help center and private data, and Chatbase describes this as a no-code knowledge base. That matches what Tomás has: the handbooks and articles would be the training material. The plugin itself is Chatbase's official MCP server and Claude connector, and using it requires a Chatbase account.